Claude Sonnet 5.6, Sonnet 5.5 and Sonnet 5 are priced identically for prompt caching in every column but one. Per million tokens, each costs $2 for base input, $2.50 for 5-minute cache writes, $4 for 1-hour cache writes and $10 for output. Cache hits differ: $0.10 on Sonnet 5.6 and 5.5, and $0.20 on Sonnet 5. Claude Sonnet 4.6 is higher throughout, at $3 input, $3.75 and $6 for the two write durations, $15 output and $0.30 for hits.